**My follow-up `ant` command gets an agent ID with literal quote marks around it. I already use `--transform id`. What's missing?**

Add `--raw-output` (short form `-r`). In the `ant` CLI for the Claude API, `--transform` picks the field with a GJSON path, and `--raw-output` prints string results without JSON quotes, so the value is ready for a shell variable:

```bash
AGENT_ID=$(ant beta:agents create \
  --name "My Agent" \
  --model '{id: claude-opus-5-6}' \
  --transform id --raw-output)

ant beta:agents retrieve --agent-id "$AGENT_ID"
```

Agents are a beta resource, and the `beta:` commands send the `anthropic-beta` header for you. Watch for typos in the path: when it matches nothing in the response body, the command exits with code 1 and prints nothing to stdout, yet the agent has already been created.